In a multi-turn Claude API conversation on Claude Sonnet 4.6, the thinking generated in the first turn is charged at generation as output. Because that model keeps previous thinking blocks by default, the same block then travels in the input of subsequent requests, where it is charged as input alongside the other history. The output charge is never repeated. This is the billing rule for thinking tokens on any Claude model that keeps previous thinking blocks.